**Installing the controller where public hosts are unreachable**

The cluster at a shipping company cannot reach GitHub or `registry.k8s.io`, and Niklas needs the Agent Sandbox controller on it for self-hosted Claude Managed Agents sandboxes. The cluster is not on GKE, so he uses `install-agent-sandbox.sh`, which accepts local copies.

He downloads the manifest elsewhere, copies the image to the company's registry, and names both copies. `IMAGE` is the image as `--help` prints it, and `COPY` is its name in his registry:

```sh
docker buildx imagetools create --tag COPY IMAGE
sh sandboxes/kubernetes/install-agent-sandbox.sh --context CONTEXT --manifest sandbox-with-extensions.yaml --image COPY
```

Two mistakes can undo the work. A copy with another digest leaves the controller in `ImagePullBackOff`. Omitting the flag later moves the controller back to `registry.k8s.io`, so the same `--image` has to be passed on every later run. Niklas records the full command in his team's runbook.